`compaction_control` marks client-side tool-runner compaction in code written for the `anthropic` Python SDK, and it is a call pattern to check when upgrading from 0.x to 1.x. Two more patterns are checked with it. One is `messages.parse(stream=...)`, found among `.parse(` calls that pass `stream=`. The other is an `isinstance(` check against `Stream` or `AsyncStream` that is aimed at a message stream. Unrelated matches such as `urllib.parse` are left alone.